`runner.Streaming()` is the streaming entry point of the tool runner in Claude's C# SDK, a beta helper that runs tools automatically. It returns a nested async sequence holding one inner stream for every API call. Create the runner with `client.Beta.Messages.ToolRunner`, passing the request parameters and your tools (here `calculateSumTool`), and consume the result with two `await foreach` loops.

```csharp
var runner = client.Beta.Messages.ToolRunner(
    new MessageCreateParams
    {
        Model = Model.ClaudeOpus5_6,
        MaxTokens = 1024,
        Messages = [new BetaUserMessageParam { Content = "What is 15 + 27?" }],
    },
    [calculateSumTool]
);

await foreach (var stream in runner.Streaming())
{
    await foreach (var streamEvent in stream)
    {
        // handle streamEvent
    }
}
```